**Under a minute of cover for failed requests**

Less than one minute is the usual window in which the sample Python async tool loop keeps retrying a failed Claude Messages API request. The window stretches if the API states how long the client should wait. Compare that with the tools that async calls are meant for, such as test runs and builds, which take minutes. The window comes from the 10 retries set on the client with `anthropic.Anthropic(max_retries=10)`.